Inside a Ruby meal-planning app sits a long hand-written class that gathers fragments of Claude's streamed reply and rebuilds a response object from them. The team is about to copy it to a TypeScript front end and a Java service.

The Anthropic SDK ships a message-accumulation helper that does this work: it collects all events of a Messages API stream into the complete `Message` object. Its name depends on the language:

- Ruby: `stream.accumulated_message`
- TypeScript: `stream.finalMessage()`
- Java and PHP: `MessageAccumulator`
- Python: `stream.get_final_message()`
- C#: `.Aggregate()`
- Go: `message.Accumulate()`
- Rust: `.accumulate()`

The Ruby app can replace its class with `stream.accumulated_message`, and the two ports can use `stream.finalMessage()` and `MessageAccumulator`. The assembled `Message` is identical to what a non-streaming create call returns.